`--transform` is an option of the `ant` CLI, the terminal client for the Claude API. It takes a query, known as a GJSON transform, and extracts fields from the API response. Since the query support is built into `ant` itself, a developer has no need for a separate tool such as `jq` to pull particular values out of the returned object.